**Rejected changes to a live Linked billing app**

A rejected change is an edit to a live Linked billing app's name, logo, homepage, or redirect URIs that Anthropic reviewed and declined. In the Claude Platform OAuth beta, the edit isn't reverted: it remains in effect, and the Claude Console shows the status **Not approved**. The restrictions from the review period continue. New connections come only through people on the **Test users** list, and the testing cap rules, such as a required cap of $50 USD or less for anyone who links, keep applying.